**Finding out whether a skill include was skipped**

A mistyped skill path and a mistyped root file name behave differently in Claude Code's Code Review. If `@.claude/skills/api-review/SKILL.md` in `REVIEW.md` points to no file, it is skipped and counted, whereas an unmatched `@review-api.md` goes unreported. Skill lines skipped over a symbolic link, a file above 30,000 bytes, a count above eight, or a code fence or unclosed block are counted as well. The tally shows in the check run's message about skipped include lines, which exists only for reviews applying `REVIEW.md` from a protected branch.